A self-hosted sandbox is an alternative place for Claude Managed Agents to execute tools. The option became available on May 19, 2026. With it, an agent's tool execution did not have to run in Anthropic's infrastructure. Ten days later, on May 29, 2026, self-hosted sandboxes also became available on Claude Platform on AWS.